**Delivery of a Claude Security scan, from the top of the report to the bottom**

This walk-through follows the Security Lead, the agent in the Claude Security plugin for Claude Code that turns workflow findings into CLAUDE-SECURITY-RESULTS.md.

**The scan reaches delivery.** Only at this point is `report-spec.md` to be loaded. Writing the report is the delivery step of the scan job.

**Opening paragraph.** Beneath the heading "Claude Security results", one paragraph records the path, revision, mode and scope, the time and the effort, and the count of findings by severity or the fact that there were none. The value of `revision.dirty` in scan-meta.json, found in the run directory, may add a remark. A value of `true` means saying that uncommitted changes or untracked files were in the working tree, without identifying them, as that detail is not recorded. A value of `null` means saying the tree state could not be determined. Anything else goes unmentioned.

**Coverage.** The first section sets out what was examined and what was not.

**Findings.** Each heading carries an `F<n>` id taken verbatim from `findings.json`, with no renumbering, reordering or invented ids. A missing number marks a candidate the verification panel did not keep under that id. Calling it rejected requires that a complete panel refuted it, and is never allowed if it appears in coverage.adversarialCasualties, coverage.preExisting or coverage.lostCandidates.

**What was verified.** The final paragraph covers the pipeline, the votes each finding survived and the verification.status in the stamp, a generated companion file. A status other than "verified" is explained plainly along with what to do about it. If the status is "verified" and a researcher did not return, the paragraph says the missing readings fall outside that word.